`anthropic.advisor` is the name that an enabled `advisor` setting reserves in Claude Managed Agents (beta). The advisor is the model that a session's primary thread consults for guidance, and it can't be listed in the `predefined_agents` list of either `subagents` or `workflows`. While the advisor is enabled, putting an agent literally named `anthropic.advisor` in either list gets the request rejected with a 400 validation error. Advisor models are not offered on Amazon Bedrock.